The trade-study-report skill of the Claude for Manufacturing plugin sets the scope of its sensitivity analysis with the phrase "plausible range." Claude is told to vary a trade study's criterion weights across that range, which the skill defines as the weightings a reasonable reviewer would actually consider. The full space of every mathematically possible combination of weights is explicitly not what the skill asks for.